**Q: Newbie question: I think D&B Finance Analytics can show me who owns a company and what other businesses it's connected to. Did I get that right?**

You did. Analyzing ownership and corporate linkage is one of the uses listed for D&B Finance Analytics in the Claude marketplace, and it covers a company's ownership structure and its related entities. The listing's example prompt is "Show the ownership structure and related entities for [Company Name]." You put the business you care about in place of the bracketed name. The listing's tools also include one named `get_company_ownership_tree`. As with every use of D&B Finance Analytics in Claude, you need a D&B Finance Analytics license.